Users of a Claude API app can be left without an answer even though a backup model is configured. Perhaps the reply declined in normal prose, which never starts a retry on another model. Or perhaps the request carried a schema, through structured outputs or strict tool use, and the classifier refusal came back without a second model being tried. Both cases are limits of refusal fallback.